**Referring to a memory whose path can change on Amazon Bedrock**

A memory's path inside its memory store, such as `/projects/foo/notes.md`, can change, yet the memory remains reachable by the same reference afterwards. On the beta memory endpoints that the Claude API offers on Amazon Bedrock, this text document is a `BetaManagedAgentsMemory` object. Retrieving it, updating it and deleting it each take a value that a path change leaves untouched. That value is the memory's ID, which appears as `id` in the response from Create a Memory.